**Model IDs usable with a `self_hosted` environment**

`self_hosted` environments in Claude Managed Agents (beta) carry no model setting; the agent's configuration picks the model. Every Claude model that Managed Agents offers works with them, including:

- Fable: `claude-fable-5-2`, `claude-fable-5-1`, `claude-fable-5`
- Mythos: `claude-mythos-5-2`, `claude-mythos-5-1`, `claude-mythos-5`, `claude-mythos-preview`
- Opus: `claude-opus-5-6`, `claude-opus-5-5`, `claude-opus-5`, `claude-opus-4-8`, `claude-opus-4-7`, `claude-opus-4-6`, `claude-opus-4-5-20251101`
- Sonnet: `claude-sonnet-5-6`, `claude-sonnet-5-5`, `claude-sonnet-5`, `claude-sonnet-4-6`
- Haiku: `claude-haiku-5-5`, `claude-haiku-4-5-20251001`